**Q: Phone-only contacts in an outreach batch. What does outreach-composer offer instead of an email?**

Two options, and the owner picks. The outreach-composer skill, part of Anthropic's Small Business plugin, has Claude offer either a call script that keeps the same opener and the same reason for reaching out, or a trip back to lead-finder to look for an email address first. The skill's gotchas file models the reply like this:

```
3 of these have a phone number and no email. I'm not drafting email for
them. Two options:

  · A call script — same opener, same reason for reaching out, built to say
  · Send them back to lead-finder to look for an address first

Which?
```

Drafting an email for those contacts, or guessing an address for them, is ruled out.